The whole point of the project, for a vendor of property-maintenance software, is that retained Claude prompts and responses end up in the vendor's own bucket. It is adopting Enterprise Frontier Safeguards (EFS) on Google Cloud, in beta (Preview), and has linked two projects to its Anthropic organization: one created last week and one that has existed for a year.

The older project needs a look. Google's data retention setting and data sharing setting must both be off for Claude models in every linked project. If either stays on, Anthropic can retain that project's requests outside the bucket. New projects begin with both settings off, so last week's project can be left alone.

One exception applies before any change is made: an organization that uses the Cyber Verification Program should ask its Anthropic account team before altering either setting.